**Strange outage today: a Managed Agents session that had been working for hours stopped taking turns, and new sessions from the same agent won't create. The agent is pinned to `"global"` and nobody edited it. What should I look at?**

Check whether the workspace's `allowed_inference_geos` list was narrowed. In Claude Managed Agents, an agent's `inference_geo` pin sets the geography that serves its model requests, and it has to stay within that allowlist. If the allowlist changes so that `"global"` is no longer allowed, both of your symptoms follow: new sessions can't be created from the agent, and running sessions refuse further turns.

Having been valid earlier gives the pin no exemption. Pins are never grandfathered, because workspaces rely on them for compliance. A session's pin also can't change mid-session.